**Teammate says supporting our own eval folder layout means forking the hillclimb report code. That sounds heavy. True?**

No fork is needed. The hillclimb report tooling in the `claude-api` skill separates an adapter, which reads your run directory, from a renderer, which produces `report.html`. When your data is not laid out like `.claude/hillclimb/<flow>/`, you write your own adapter, and its only contract is:

```
adapter.load(path) -> dict
```

Your function reads whatever files you have and returns a dict that conforms to the hillclimb state schema (v2). You then hand that dict to the renderer directly:

```
render.render(state)
```

The script `build-report.mjs` contains the one-liner for that call. If your runs already follow the `.claude/hillclimb/<flow>/` layout, the built-in adapter covers them.